**I have scRNA-seq data saved as `.h5ad` files. Can Anthropic's Bio-Research plugin run quality control on them?**

Yes. The Bio-Research plugin includes a skill called Single-Cell RNA QC, which automates quality control for single-cell RNA sequencing (scRNA-seq) data and follows scverse best practices. The `.h5ad` format is supported, and so is `.h5`. The skill uses MAD-based filtering, and it produces comprehensive visualizations. It is one of five analysis skills in the plugin, which you can use with Claude Cowork or install directly in Claude Code.